**Q: Our repo's `.claude/settings.json` has `"disableArtifact": true`. Can I override it in my local settings to get artifacts back?**

No. In Claude Code, `disableArtifact: true` turns off the Artifact tool, which publishes session output as a private web page on claude.ai, for every session that the file applies to. No other settings file turns it back on, and writing `disableArtifact: false` in your local file is simply ignored.

The key is accepted in any settings file (user, project, local, or managed), so it has to be removed from the file that sets it. When the key is unset, the tool follows your account's availability. Note that `disableArtifact` is deprecated, and `enableArtifact` is its replacement.